**Excluding and including accounts in Claude Approvals**

To keep a pull request's authors from filling a seat, Claude Approvals lets a people list in `.claude/approvals.yml` subtract accounts with a quoted `!` item, which needs a neighbor that has no `!`:

```yaml
from: [acme/payments, "!pr/authors"]
```

Inside a condition the quotes are single, as in `"ANY pr/authors = [humans, '!acme/interns']"`, and a login such as `'ana-acme'` takes single quotes there too. Accounts can be added by login, by a team of the repository's GitHub organization, through the facts `pr/authors` and `pr/opened_by`, or as one bot. A bot is written like `bot:dependabot`, dropping `[bot]`, while Claude's apps are `bot:claude`.